**MCP Server Card**

A Server Card is a static JSON document that describes a remote Model Context Protocol (MCP) server well enough for a client to connect to it before any protocol exchange takes place. It is defined in SEP-2127 under the identifier `io.modelcontextprotocol/server-card`, and it is served as `application/mcp-server-card+json`. A card is advisory only. Wherever its contents disagree with what the live connection reports, the live value wins.